**Question:** I'm building a cost history for our Claude usage and marked September 29, 2025 as "price change, all platforms" because of global endpoint pricing. Correct?

**Answer:** That label is too broad. Global endpoint pricing, introduced on September 29, 2025, applied to two platforms: Amazon Bedrock and Vertex AI. Claude API pricing was unaffected by it. In your history, attach the entry to any Claude usage that ran through Amazon Bedrock or Vertex AI, and leave it off the rows for traffic sent straight to the Claude API. A more accurate label would be "September 29, 2025: global endpoint pricing introduced for Amazon Bedrock and Vertex AI; no change to Claude API pricing."